Anthropic's internal output-cap benchmark measures how a limit on the tokens a model can produce in one turn affects an agent's results. It uses about 130 repository tasks, a plain API agent loop and one attempt per task. Three caps were tested: 16,384, 64,000 and 128,000 tokens. In the Claude Opus 5.5 and Claude Fable 5.2 runs, any turn that reached the cap ended the whole attempt.